The back page of a printed desk calendar has room for a short list of mathematical curiosities: no fewer than three, no more than five. Generating it from Ruby, the developer reasons that a size limit describes the array, so he starts attaching it to the array type.

That is the wrong spot. In the Claude Ruby SDK's structured outputs models, which are classes that define the schema Claude's response follows, `Anthropic::ArrayOf[T]` names only the element type. The array-level constraints `min_items:` and `max_items:` are keywords of the field declaration, meaning the `required` or `optional` line.

```ruby
class FamousNumber < Anthropic::BaseModel
  required :value, Float
  optional :reason, String
end

class Output < Anthropic::BaseModel
  required :numbers, Anthropic::ArrayOf[FamousNumber], min_items: 3, max_items: 5
end
```

Both keywords come after the closing bracket of `ArrayOf[FamousNumber]`, separated by commas. A list declared with `optional` takes them in the same position.